`CELLS` is the list of configurations in the tau2-bench sweep of Anthropic's eval-audit-and-sweep skill. Per the skill's reference, `claude-haiku-4-5` rejects `adaptive` thinking and has no `effort` parameter, so it gets 2 cells. `claude-sonnet-4-6` and `claude-opus-4-7` accept both and get 6 cells each.

```python
CELLS = []
for thinking_label, thinking_json in [("toff", ""), ("ton", '{"type":"enabled","budget_tokens":4096}')]:
    CELLS.append({"model": "claude-haiku-4-5", "thinking_label": thinking_label,
                  "thinking_json": thinking_json, "effort": ""})
for model in ["claude-sonnet-4-6", "claude-opus-4-7"]:
    for thinking_label, thinking_json in [("toff", ""), ("ton", '{"type":"adaptive"}')]:
        for effort in ["low", "medium", "high"]:
            CELLS.append({"model": model, "thinking_label": thinking_label,
                          "thinking_json": thinking_json, "effort": effort})
```